# A conversation about database-backed memory in Java

Two engineers are adding Claude's memory tool to a Java service. The tool lets Claude keep files under `/memories` across conversations, and the application performs every operation.

**Priya:** Our data lives in a database, and this tool talks about files.

**Tom:** `/memories` is a prefix that our code maps onto real storage, and database keys qualify. In Java we implement `BetaMemoryToolHandler`, and the SDK helper manages the tool interface and the tool-use loop. Python and C# teams subclass `BetaAbstractMemoryTool`, and TypeScript teams use `betaMemoryTool`. Any of them can sit on disk files, a database, cloud storage, or encrypted files.

**Priya:** We already list the tool in the request. What remains?

**Tom:** The second step, a client-side handler for every memory command. It must also refuse any path outside `/memories`, which is the defense against path traversal.

**Priya:** How does a table answer a `view` of a directory?

**Tom:** We build the recommended listing from the keys. A header comes first, then size, tab, and path on each line, at most 2 levels deep, without dot-prefixed items or `node_modules`. Sizes are human-readable:

```text
Here're the files and directories up to 2 levels deep in /memories, excluding hidden items and node_modules:
4.0K	/memories
5.5K	/memories/accounts.txt
```

**Priya:** Does the header have to match word for word?

**Tom:** No. Claude reads whatever text we put in the `tool_result` block that answers its call, so the documented strings are recommendations, and we can change them if the service needs to. Every command still needs an implementation.